**Opening GitHub, npm and PyPI with one entry**

Commands in Claude Desktop on 3P (third-party deployments) can be given access to common package sites such as npm and PyPI, along with GitHub, through one value instead of a list of individual hosts. The access works in both directions for GitHub: `github.com` is part of the set, so a command allowed to reach it can send data there under any account. The value is `$packageManagers`, written as the `host` of an entry in `allowedEgressHosts`.

```json
[{"host": "$packageManagers"}]
```